**Where an attachment goes when you message a Claude Code session from web or mobile**

The destination depends on the session type. For a cloud session, the attachment lands in the cloud environment belonging to that session, with no copy placed on your computer. For a Remote Control session, a file from the web or mobile app, or a photo from the mobile app, is saved locally and removed after `cleanupPeriodDays`, the retention setting. The local folder is `~/.claude/uploads/<session>/`.